**The four concepts behind Claude Managed Agents**

Claude Managed Agents is Anthropic's beta service for running Claude as an autonomous agent in managed infrastructure. Its design rests on four concepts: agent, environment, session and events.

An **agent** describes what will do the work. It bundles a model, a system prompt, tools, MCP servers (connections to external tool providers) and skills. The definition is reusable: it is created a single time, and any number of later sessions point to it by its ID.

An **environment** describes where the work happens. It is a configuration that selects one of two sandbox types, a cloud sandbox that Anthropic manages or a self-hosted sandbox on infrastructure that you run.

A **session** is the live instance. Starting one means naming an agent and an environment configuration, after which the agent runs inside that environment, carries out a particular task and produces outputs.

**Events** are the messages that pass between your application and the agent. User turns, tool results and status updates are all events. Your application submits user messages in this form, Claude runs tools on its own, and results come back as a stream of server-sent events (SSE).

The concepts map onto a five-step workflow. First you create an agent, and second an environment. Third, you start a session that references both. Fourth, you send events and stream the responses. The fifth step applies as needed: steer the agent or interrupt it.

A useful way to keep the terms apart is that agents and environments are configuration, a session is that configuration in motion, and events are the traffic that flows during the session.